**How to audit a project before pointing it at `claude-sonnet-5-6`**

These steps find likely breakage before any traffic moves to Claude Sonnet 5.6 on the Claude API.

1. **Get a read-only list of problems.** Ask Claude to survey the project without changing it:

```text
/claude-api list what breaks moving to claude-sonnet-5-6. Don’t edit code.
```

2. **Search your request-building code for three patterns.** Look for places that force the model to use a tool, places that prefill (write the start of the assistant's answer in advance), and places that set sampling parameters, which tune how output tokens are picked. Each of these can make Claude Sonnet 5.6 respond with a 400 error.

3. **Compare what you found with the published rules.** The migration guide for this model has a part titled "Request requirements", at https://platform.claude.com/docs/en/models/sonnet-5-6/migration-guide#request-requirements. It covers the settings that can trigger a 400. Forced tool use, prefill and sampling parameters are named as examples, so read it in full instead of stopping at those three.

4. **Find hard-coded limits.** A constant written for an older model may not match Claude Sonnet 5.6, which has a 1M-token context window and a 128K-token maximum output. The Models API lets your program look up a model's limits and capabilities at run time, which avoids copying numbers into source files. Its reference is at https://platform.claude.com/docs/en/api/models/list.

5. **Make the change.** Once you have reviewed the findings, have Claude carry out the move:

```text
/claude-api migrate this project to claude-sonnet-5-6
```